For weeks, a clinic receptionist named Joy asked Claude each morning what was on her calendar, and it answered from the linked service. Today it can't get into the calendar, and she has started copying appointments into the chat by hand.

Her calendar is linked through a Claude connector, which lets Claude find information and take actions in an outside service after she signs in. Claude can lose access to a service after the initial setup, and when that happens the connector's row displays **Reconnect**.

To restore access, Joy opens her connectors list at claude.ai/customize/connectors/yours, looks for **Reconnect** on the calendar connector's row, selects it, and signs in to the service again.

If the row shows no such prompt, she can also check that the connector's toggle is on for the conversation by selecting **+** in the message box and looking under **Connectors** or **Plugins**.